# Reading the signs at the end of a `claude -p` run

Claude Code's non-interactive mode reports what happened to background work through a few stderr lines, and a stopped run through its exit code.

**`Waiting for background work to finish`** opens a line that names the work still in progress. It prints after the run has waited five seconds, provided stderr is a terminal. When the output format is `json` or `stream-json`, stdout must also not be a terminal. The JSON that a script consumes never includes this line.

**`Background tasks still running`** opens a line showing that the 10-minute cap on waiting for background work was reached and that Claude Code stopped the named work. Check for it when a run exits with code 0 and a background subagent's work is absent from the answer. A higher cap extends the wait, to 30 minutes in this case:

```bash
CLAUDE_CODE_PRINT_BG_WAIT_CEILING_MS=1800000 claude -p "<prompt>"
```

**`Nothing reads the output any more`** can appear when a program passes `--input-format stream-json` and closes stdin and stdout both. Background commands and Monitor watches can stop early in that state. Reading stdout until the run exits lets them finish.

**Exit code 143** is what a run returns after SIGTERM. Any Bash command that was still running had its process tree terminated, and the session records the command as killed. Claude Code then ran `SessionEnd` hooks and exited. During that exit it began no new tool call, made no new model request, and ran no other kind of hook.